**`expires_in_seconds` on Upload File**

`expires_in_seconds` is an optional numeric form-data parameter of the Claude API's Upload File endpoint, `POST /v1/files`. It gives the number of seconds, counted from the upload, until the file expires. At that point the file's bytes become permanently unavailable. The value has a minimum of 3600 (one hour) and a maximum of 7776000 (ninety days). To request the shortest allowed lifetime with curl, add a second form part next to the file:

```bash
-F 'file=@/path/to/file' \
-F 'expires_in_seconds=3600'
```